**Close reading: one `tools` list, two kinds of entry**

The Python call below creates a Claude Managed Agents agent with a role and a tool of its own. The commentary follows it from top to bottom.

```python
agent = client.beta.agents.create(
    name="Code Reviewer",
    model="claude-opus-5-6",
    system="You are a senior code reviewer.",
    tools=[
        {
            "type": "agent_toolset_20260401",
            "default_config": {"permission_policy": {"type": "auto"}},
            "configs": [
                {"name": "web_fetch", "enabled": False},
                {"name": "web_search", "enabled": False},
            ],
        },
        {
            "type": "custom",
            "name": "run_tests",
            "description": "Run the test suite",
            "input_schema": {
                "type": "object",
                "properties": {
                    "test_path": {"type": "string", "description": "Path to test file"}
                },
                "required": ["test_path"],
            },
            "permission_policy": {"type": "auto"},
        },
    ],
)
```

**`name`, `model`, `system`.** These label the agent, select `claude-opus-5-6` and assign the reviewer role through the system prompt.

**`tools`.** Built-in and custom tools share this single list, and each entry's `type` tells them apart.

**The first entry.** `agent_toolset_20260401` is the built-in toolset. Its `configs` list addresses individual tools by name and turns them on or off; here both web tools are disabled.

**The second entry.** A custom tool consists of `"type": "custom"`, a `name`, a `description` and an `input_schema` written in JSON Schema. The `run_tests` schema describes an object with one required string, `test_path`.

**The two `permission_policy` keys.** Their depth differs. The toolset nests its policy inside `default_config`, while the custom tool carries the key at its top level, next to `name`. Under the `auto` policy a call can pause for approval. An unattended run should answer `deny`, and no application should answer `allow` to every paused call.